Anthropic's Enterprise AI Transformation Guide sets two critical guidelines for choosing an AI pilot, and the first is to evaluate candidates against clear ROI (return on investment). The evaluation covers potential business impact in specific terms like cost reduction or time savings, technical feasibility, user receptivity or process disruption, and resource requirements. Those resource requirements include both technology costs and implementation effort.